**Q: Small-business plugin, inventory-planner skill: what happens when the reorder math comes out negative?**

Claude doesn't report it as a quantity. The inventory-planner skill in Anthropic's small-business plugin computes the order like this:

```
order_qty = target − stock_on_hand − units_on_order
```

The target is the stock needed for 60 days plus the lead time at the 28-day sales rate. If stock on hand and units on order together exceed that target, the result falls below zero. The skill tells Claude never to return a negative quantity, because a figure below zero means there is already enough stock. That item goes on the no-action list instead of appearing as a reorder.